An engineer at a restaurant reservation service wrote a rule that lets any request skip the bot challenge if its User-Agent contains `Claude-Agent`. A colleague points out in review that she could pass the rule from her own laptop by typing that header herself.

Her objection is correct: anyone can send the same User-Agent header. The `Claude-Agent` token indicates agentic browser use, in which some Claude products, including Claude Duet, drive an Anthropic-hosted browser to complete tasks at a user's direction, but the token alone doesn't prove where a request came from.

Before concluding that a request is genuine, the rule should also check that it originated from one of the IP addresses listed under Claude-Agent at https://claude.com/.well-known/sail. Those addresses may change over time, so Anthropic recommends updating rules from the file automatically rather than hardcoding them.